**Telling Claude when a hook could not run its check**

If Claude Code shows Claude the message "API policy hook: jq is missing or failed, so this edit was not checked.", no policy check took place on that edit. The cause is jq: either it is absent or its attempt to read the file path failed. An `||` branch catches the failure, writes the line to stderr and exits 2, the code that surfaces a hook's message to Claude. This branch opens Claude Academy's example hook script, `.claude/hooks/api-policy.sh`.

```bash
file=$(jq -er '.tool_input.file_path') || { echo "API policy hook: jq is missing or failed, so this edit was not checked." >&2; exit 2; }
```